**Sending null clears `system` and `description`, so I assumed `"metadata": null` would wipe my Bedrock agent's metadata too. It didn't. Bug?**

It isn't a bug: `metadata` behaves differently from those fields. With the Update Agent endpoint of Claude Managed Agents on Amazon Bedrock (beta), setting the whole `metadata` field to null never clears it, and you shouldn't send it. One of two things happens. Either the service ignores the null, or it fails the request with a 400 error and saves nothing.

To empty an agent's metadata, name each existing key and set that key to null. For an agent whose keys are `foo` and `team`, the body is:

```json
{"metadata": {"foo": null, "team": null}}
```

If you just want the metadata untouched, omit the field.